# Design note: delegating plugin administration on Claude Team and Enterprise

**Question.** Which roles can handle the plugins that members publish to a Claude organization, and what can be delegated to someone who isn't an Owner?

**On Team.** Owners and Primary Owners do this work. They change the **Publishing** setting, which controls member publishing, and they approve or deny the publish requests that wait under **Requests** in **Organization settings**. The role labeled **Admin** in the members list doesn't include the plugin settings.

**On Enterprise.** Custom roles allow delegation, and the requirements differ by task:

| Task | Who can do it besides Owners and Primary Owners |
| :- | :- |
| Change **Publishing** | A custom role that includes managing the organization's libraries |
| Approve or deny a publish request | A custom role that includes managing the organization's libraries |
| Set a plugin's availability for a user group | A custom role with **Libraries** set to **Can manage** and **Identity & Access** set to **Can view** |

Group availability is the task with an extra requirement. A role with library management alone covers policy and review, but assigning availability to groups also needs **Identity & Access** at **Can view**. The library permission is the **Libraries** row in the roles editor at **Organization settings > Roles**.

**Staffing consequence.** A reviewer can't review their own request. If a reviewer also submits plugins, the organization needs a second eligible reviewer.

**After publication.** Member-published plugins are managed alongside the organization's other plugins on the **Inventory** tab. Availability is set there, and a plugin can be deleted from its menu.